Whenever a login problem cuts the remote link to his Claude Code session, a technical writer named Oskar quits the program and starts over. It works, but it interrupts his documentation edits each time.

Quitting is unnecessary, because the local session keeps running after a `Remote Control disconnected` login error. Two commands restore Remote Control:

```text
/login
/remote-control
```

`/login` signs him in to claude.ai again, and `/remote-control` reconnects the session. The end of the message tells him whether the second command is needed. Messages ending `run /login to restore Remote Control` don't need it, since Claude Code reconnects on its own once he signs in. A message such as `Remote Control disconnected — Claude.ai login was rejected — run /login, then /remote-control` needs both commands, in that order.